**Claude Instant IDs in existing code**

Claude Instant models were retired on November 6, 2024, a date that applies to Anthropic-operated platforms such as the Claude API. Retired means unavailable: requests fail, and on the Claude API the Messages API returns a 404 `not_found_error`. Anthropic's recommended mapping for the three IDs is:

```text
claude-instant-1.0 -> claude-haiku-4-5-20251001
claude-instant-1.1 -> claude-haiku-4-5-20251001
claude-instant-1.2 -> claude-haiku-4-5-20251001
```

Any code still holding a string from the left column refers to a model that can no longer be called there.